A code-review tool built on the Claude API reads changed files one per turn, although the reads are unrelated. The developer has confirmed that tool results are grouped correctly in one user message.

Weak prompting is another common cause of missing parallel tool calls, meaning several calls in one response. When default prompting isn't sufficient, the stronger system prompt for Claude 4 and later models is:

```text
<use_parallel_tool_calls>
For maximum efficiency, whenever you perform multiple independent operations, invoke all relevant tools simultaneously rather than sequentially. Prioritize calling tools in parallel whenever possible. For example, when reading 3 files, run 3 tool calls in parallel to read all 3 files into context at the same time. When running multiple read-only commands like `ls` or `list_dir`, always run all of the commands in parallel. Err on the side of maximizing parallel tool calls rather than running too many tools sequentially.
</use_parallel_tool_calls>
```

Independent file reads are exactly the case this block describes.